The event named `org_user_trusted_devices_revoked` marks a finished sign-out in a Claude Enterprise (claude.ai) organization. The Admin API writes it each time a request to sign a member out everywhere, a feature in beta, runs to completion. The **Sign out everywhere** action on the Members page produces this identical event, so both routes share one name in the records. Owners find it in the audit log export that they download in claude.ai. A request that stops partway is left out of the audit log.